**Server-side Auto mode checks has no effect on Bedrock Mantle**

The **Server-side Auto mode checks** setting in Claude Desktop has no effect with the Amazon Bedrock Mantle provider. An administrator who follows "Test Auto mode checks on one device" therefore skips any instruction about that setting. Where the test's results table says to check a gateway, the Mantle administrator checks the proxy that was set with a base URL key, if the deployment uses one.